**Q: I figured the Risotto plugin for Claude can only view runbooks, and that editing them has to happen somewhere else. True?**

That belief is mistaken. The Risotto plugin in the Claude marketplace provides eight runbook tools, and four of them make changes: create_runbook, update_runbook, delete_runbook and duplicate_runbook. The other four retrieve information. list_runbooks lists runbooks, get_runbook fetches one, list_runbook_revisions lists revisions of a runbook, and list_ticket_runbook_history lists runbook history for tickets. With this set, the plugin covers creating, updating, deleting and duplicating Risotto runbooks as well as viewing them, their revisions and their ticket history.